**Crossword Puzzle Maker: an overview**

Crossword Puzzle Maker is a plugin listed in the Claude marketplace. Pagespool made it. With the plugin added, a person can ask Claude for a crossword and receive a sheet meant for printing. The request can start from any of three kinds of material: a topic, a list of words, or a person.

The printed result has a fixed layout. It holds the grid and the clues, and the answers appear on the last page. Someone who asks for a puzzle about a topic therefore gets both the puzzle and its solution in the same printable output, with the solution at the end.

Pagespool's listing names three settings where it says the plugin works: lessons, birthdays and languages the user is learning. Those settings line up with the kinds of input the plugin accepts. A lesson can supply a topic or a word list, a birthday centers on a person, and a language being studied supplies vocabulary.

In the marketplace, each plugin's developer tier tells users something about who stands behind it. Crossword Puzzle Maker carries the Verified tier. A verified plugin is one that comes from a developer whose identity Anthropic has verified.